A game studio uses a Claude Managed Agents session to localize quest dialogue. Its Java worker treats any reported error as fatal: it closes the connection and marks the batch as failed, without seeing what the session does afterward.

Errors and termination need different handling. A session error event should not end the stream loop, because work can stay open after the error. A terminated event should break the loop. In the Anthropic Java SDK, the checks are `event.isSessionError()` and `event.isSessionStatusTerminated()`:

```java
try (var stream = client.beta().sessions().events().streamStreaming(session.id())) {
    for (var event : stream) { // Java SDK 3.3.0+
        if (event.isSessionError()) {
            System.out.println("\n[Error]"); // keep streaming
        } else if (event.isSessionStatusIdle()) {
            if (!event.asSessionStatusIdle().stopReason().isRequiresAction()) break;
        } else if (event.isSessionStatusTerminated()) {
            break;
        }
    }
}
```

The worker logs the error and reads on. It leaves on termination, or on an idle event whose stop reason is not `requires_action`, the reason that means the session is waiting on the client.